A restaurant group's inventory agent can place supplier orders through functions that the group's own server runs. Before launch, the backend engineer needs a rule for when a function call in Claude's reply should be executed.

The agent uses Resumable Messages (beta, header `resumption-2026-10-08`). When a response has no `available` token in `stop_details.resumption`, `stop_reason` sets the rule:

| `stop_reason` | What the server does |
| --- | --- |
| `tool_use` | Adds this response's `content` to the turn's `assistant` message, then handles the client tools |
| `refusal` | Doesn't run the response's tool calls |
| `schema_enforcement_failed` | Discards the response and doesn't run its tool calls |

The last case is rare, but it needs its own branch. For `tool_use`, looking at the final response alone isn't enough, because earlier responses of the same turn can contain tool calls too.